**Four lists that look alike: where each address belongs**

Enabling workload authorization grants (beta) on self-hosted Claude Managed Agents means placing addresses in the settings file. Grants let the server obtain an OAuth access token per agent from the authorization server that protects an MCP server. Four settings take address-like values, and each follows a separate rule.

```yaml
mcp:
  allowed_hostnames:
    # Keep your other entries here
    - mcp.example.com:443
    - login.example.com:443
agent_identity:
  wag:
    authorization_servers:
      - issuer: https://login.example.com
        # client_id: cma-deployment-1
        urls:
          - https://mcp.example.com/tickets
```

**`mcp.allowed_hostnames`** takes `host:port` values for three destinations: the MCP server, the authorization server and its token endpoint. Above, `login.example.com:443` counts for two of them, because the issuer URL and token endpoint share that host. Spell out each port in use, as a bare hostname opens all of them.

**`mcp.private_hostnames`** reverses the port rule and takes the name alone. Add a new private host here too if its DNS records are under your control.

**`urls`**, inside an `agent_identity.wag.authorization_servers` entry, lists MCP server URLs next to the `issuer` URL and, when the authorization server requires a client, a `client_id`. It is not a request filter. A caller who can save an agent or start a session can direct MCP requests to any path on `mcp.example.com:443`, not only `/tickets`. A port where some service trusts requests from your network must therefore never be allowed. Both the authorization server's owner and the MCP server's owner have to rule out such a service on the needed ports before you add hosts, and you stop if either cannot.

**`agent_identity.direct.audiences`** is the list where a token endpoint must never appear. If it did, an MCP server could offer an agent token at that endpoint as a grant.